Shared issuers and agent token claims both need review when upgrading self-hosted Claude Managed Agents from 0.17.0 or earlier to 0.20.0. With an issuer that other organizations share, Google and GitHub Actions being examples, limit who gets a role. Skipping that step means the server might not start, or strangers might be able to sign in. If you run a service that verifies agent tokens, update its rules for the new claims, because otherwise a deny rule on `sub` lets tokens through.